The unified HIPAA configuration is an organization setting on Claude Enterprise plans for organizations that handle protected health information (PHI) and have a Business Associate Agreement (BAA) with Anthropic. Once it is applied, an Owner of the Claude organization can turn on three cloud features: Claude Code cloud sessions, scheduled tasks that run in the cloud, and Remote Control. Applying the configuration does not switch these features on by itself. The BAA covers each of them only after the unified configuration is applied and an Owner has that feature turned on.